Finding a company's Claude Team or Enterprise organization during sign-up, known as organization discovery, is not the only route in. An admin can add someone directly from admin settings, or an admin or existing member can email that person an invitation. A third route lets a person join directly through a link that an admin shares. If the admin has since disabled or regenerated it, the old one fails and the fix is to ask the admin for a fresh one. This shared link is called an invite link.